The effort parameter, which controls how many tokens Claude spends on a response, is eligible for zero data retention, with restrictions that apply to Covered Models. It is also HIPAA eligible. The endpoint to which this data handling status applies is `/v1/messages` with `effort`. In the Messages API, the level is supplied as `output_config.effort` on the request.